Ticket routing at a concert venue's help widget is split three ways: Claude Haiku 4.5 for sorting messages, Claude Sonnet 4.5 for drafting replies and Claude Opus 4.5 for refund disputes. The developer hunts for a single "Claude 4.5" write-up to hand to a teammate and cannot find one on the Claude Platform "Model cards" page.

That page lists the 4.5 models individually. Each has its own system card, the document in which Anthropic describes a model in detail:

- Claude Haiku 4.5: https://www.anthropic.com/claude-haiku-4-5-system-card
- Claude Sonnet 4.5: https://www.anthropic.com/claude-sonnet-4-5-system-card
- Claude Opus 4.5: https://www.anthropic.com/claude-opus-4-5-system-card

Because the widget uses all three models, the teammate needs all three links. The Claude 4 models share one group card, but version 4.5 is not arranged that way.